**Timestamps in risk alert emails are all UTC**

*The risk detection emails from our self-hosted Claude Managed Agents server show UTC times, and people keep misreading them. Is there an email-only option for that?*

The setting that controls them is `console.timezone`, and it isn't email-only. It takes an IANA time zone name and defaults to `UTC`. It sets the zone of the times in emails and also the zone of the daily risk detection check, which by default runs at 6:00 AM UTC. Changing it therefore affects both.

On Kubernetes it looks like this:

```yaml
server:
  config:
    console:
      timezone: Europe/Berlin
```

The environment variable is `CMA_CONSOLE__TIMEZONE`, but on Docker Compose and Kubernetes you set it in the settings file. Apply the change afterward.